**Our Claude organization has a HIPAA-ready configuration. If we enable Docs and Slides, they come under our BAA like everything else, correct?**

They don't. In an organization with a HIPAA-ready configuration, an Owner can turn on Claude Docs, Slides, Design, Data, and Motion (beta) in Organization settings > Artifacts after accepting the terms. Being able to turn them on doesn't extend your coverage: these features aren't covered under your Business Associate Agreement (BAA). Keep protected health information (PHI) out of all five, whether the artifact is a doc, a deck, a design, a dashboard, or an animated video.